Kepler's benchmarking of frontier models found that the clearest difference between them was how each handled uncertainty. Where one term could have two meanings, most models picked a meaning and kept going, while Claude stopped and asked the analyst to decide. Kepler CEO Vinoo Ganesh said the behavior "matters more than any benchmark score," because one wrong assumption early in a financial analysis breaks everything downstream. Anthropic's April 30, 2026 article does not state which Claude version was tested; in Kepler's pipeline, Opus 4.7 handled the resolving of ambiguity.